The primary thread of a Claude Managed Agents session may consult another model in the middle of a turn if that model is on the roster as an advisor. Such an entry is marked with `type: "advisor"` and identifies the model by id in its `model` string. In the beta Sessions API this platform advisor entry is `BetaManagedAgentsAdvisor`.

```json
{"type": "advisor", "model": "<advisor model id>"}
```